**What IP will our API see when Claude Tag calls it?**

That depends on where your sessions run. When Claude Tag runs in an Anthropic-hosted environment, its calls to your services originate from Anthropic's published outbound IP addresses, so your API's logs will show one of those as the source. The protocols are limited too. Traffic from that environment travels over HTTP and HTTPS and nothing else, so the API has to answer on one of those two. Sessions behind a self-hosted Agent Proxy behave differently: the requests the proxy forwards leave from your own network, although certain requests still originate at Anthropic.